`allowed_domains` is an optional List of String in the `web_search` configuration of the `anthropic_beta_agent` resource, which the Anthropic Terraform provider uses to define a Managed Agents agent. When it is set, the web search tool returns only results whose host is one of the listed domains or a subdomain of one of them. It cannot be combined with `blocked_domains`, the attribute that keeps listed domains out of results.

```terraform
# inside tools.agent_toolset_20260401.configs.web_search
allowed_domains = ["docs.example.com"]
```